**`workflow_run.status_running` and `workflow_run.status_idle`**

These two Claude Managed Agents (beta) events report the status of an open dynamic workflow run, a run the agent started that has not ended. Add them to the `types[]` filter, next to `workflow_run.created` and `workflow_run.status_ended`, when listing session events. Once an open run has a status event, the newest one says whether the run is running or idle. Two limits apply: `workflow_run.status_running` does not mean that a thread is at work, and a run paused after an interrupt might still show as running.